Consulting firms and systems integrators still required significant skills uplift before they could build full agentic workloads, in the view of Quantium, the Australia-headquartered AI and data analytics company. Its executive Justin Spratt framed this as a workforce-retooling challenge in a Q&A with Anthropic, noting rising demand for engineers able to spec, build and deploy agents in days, and for consultants to pair with them. His name for that practice, which he saw displacing traditional software engineering, was AI-native engineering.